A catering-quote chatbot ships in two builds, one calling the Claude API and one calling Amazon Bedrock (bedrock-runtime). Clients revise menus for dozens of messages, and the developer wants the early back-and-forth summarized while the newest changes pass through exactly as written.

Both builds can use keep-tail compaction on the Messages API. It is in beta on select models and requires one beta, `compact-2026-09-04`. The builds differ in how they deliver it. On the Claude API, the Python SDK takes it as `betas=["compact-2026-09-04"]` on `client.beta.messages.create`. On bedrock-runtime the feature is available through the InvokeModel API, and the beta belongs in the request body. Two requests need it: the compaction request carrying only the older messages, and the following request that sends the summary block, the kept turns and the new `user` message.